**Our chunker assumes a fixed number of tokens holds a page of text. Still true on Claude Haiku 5.5?**

*We calibrated it on Claude Haiku 4.5 and haven't touched it since.*

It needs recalibrating. Claude Haiku 5.5 uses the same tokenizer as Claude 4.7 and later models, and the same text comes out as approximately 30 percent more tokens than on Claude Haiku 4.5. The exact increase depends on the content, so treat that figure as a rough guide and measure your own material.

A given number of tokens now holds less text. The same effect reaches output: a `max_tokens` limit tuned for Claude Haiku 4.5 might cut off an equivalent response. Requests, responses and streaming events keep the same shape, so the change affects only what you measure or budget in tokens.